While reviewing roles in Claude Enterprise, Daniel, an organization Owner at a logistics firm, notices one that nobody at his company made. It carries the text "Granted by Anthropic and managed centrally. These grants are read-only." He wonders whether he must build his own role before his staff can use the program that Anthropic approved.

He doesn't need to. A program, or grant, is issued by Anthropic to an organization and reaches members through roles, in one of two ways. For some programs, Anthropic creates the role itself, and the read-only message marks such a role. Daniel can't change which grants it holds, but he can assign his groups to it, and doing so gives those groups access to the program. For other programs, the organization adds the grant to a role of its own, using the Grants section on the role's Models tab.